Release day at a regional telecom means someone zips the network-diagnostics plugin and uploads it by hand. The team wants CI to send every tagged build and to decide for itself when technicians receive one.

The Plugins API supports that pipeline for Claude Enterprise organizations. It is not available to Claude Console organizations or to organizations with HIPAA readiness enabled. The team should check three conditions first:

- The plugin is organization-owned.
- It sits in a `manual` marketplace, because a marketplace synchronized from Git accepts no uploads.
- The Enterprise Admin API key has both `read:plugins` and `write:plugins`.

This request lists the marketplaces that qualify:

```
GET /v1/organizations/plugin_marketplaces?owner_type=organization&source=manual
```

After a one-time setup that pins the plugin to a chosen version, which cannot be undone, each upload is stored without being served. The pipeline promotes a build when it is ready.